**Can someone show me RAG retrieval with actual numbers? The theory isn't clicking for me.**

Claude Academy's retrieval-augmented generation (RAG) example uses an imaginary embedding model that turns any text into two numbers: a medicine score and a software engineering score. After normalization (scaling to length 1.0), the Medical Research chunk is [0.944, 0.331] and the Software Engineering chunk is [0.295, 0.955].

A user then asks what the software engineering department did this year, and the normalized query embedding is [0.112, 0.993]. Cosine similarity, where 1.0 means the vectors point in exactly the same direction, gives:

- Query vs. Software Engineering: 0.983
- Query vs. Medical Research: 0.398

The Software Engineering chunk scores higher, so it is retrieved and passed to Claude along with the question.